Someone reading a finished research synthesis from Anthropic's product-management plugin first meets the methodology, the research questions and the timeframe, gathered under Research Overview. After that come Key Findings, Opportunity Areas, Recommendations and Open Questions, with User Segments / Personas placed after the findings when distinct segments show up in the research. This outline is defined by the plugin's synthesize-research skill in anthropics/knowledge-work-plugins.